The `extensions` field of capabilities is how clients and servers advertise optional extensions beyond the core protocol in Model Context Protocol (MCP) revision `2026-07-28`. It is a map whose keys are extension identifiers and whose values are per-extension settings objects. Each identifier MUST follow the `_meta` key naming rules, and the prefix is mandatory, as in `io.modelcontextprotocol/ui` or `io.modelcontextprotocol/tasks`.